Leaving out `speed`, repeating the settings to keep, and then switching over to the new agent version are the steps for holding an agent on Claude Opus 4.8 without fast mode. The first two happen in the `model` object sent with the agent update, and that update is what creates the new version. The last step follows the same changes as when a model is retired. This procedure applied in Claude Managed Agents after November 30, 2026, when fast mode (`speed: "fast"`) was removed for Claude Opus 4.8.